**URL format and commit pinning for external plugins**

An external plugin in a Claude marketplace is expected to be pinned by a `sha` of 40 lowercase hex characters. Its location, given in `source.url` or `source.repo`, must take the `owner/repo` form or match the pattern `^https://[A-Za-z0-9./_-]+$`. The `validate-plugins` GitHub action in anthropics/claude-plugins-community names the location rule invariant I4 and the pinning rule invariant I5. The latter is treated as WARN under the default `warn-invariants` value, and the `sha-exempt` input lets named plugins leave the SHA out.